The onboarding lead at a sales-coaching startup forwards Anthropic's key setup template to a client untouched. The client writes back puzzled: the template is full of angle-bracket placeholders and never says where to reply.

For Enterprise Frontier Safeguards (EFS) on Claude Platform, the instructions that tell a customer how to create their own encryption key come as a template, `customer-key-setup.md`. The platform company edits it in three places before sending it:

1. Replace every `<ORGANIZATION_UUID>` with the ID of the organization that carries the customers' traffic.
2. Replace every `<USER_PROFILE_ID>` with that customer's user profile ID.
3. Add where the customer should send the key details.

The word "every" matters, because the placeholders appear both in the list of IDs at the top and inside the AWS key policy block. Those two IDs tie the key to the customer's account with the platform company.